**Q: If I connect Clio to Claude through the plugin, Claude is still limited to what my own Clio account can see, yes?**

Yes, according to the Clio plugin's listing in the Claude marketplace. The listing makes two statements on this point: "Your matters and firm data stay securely governed in Clio" and "Claude reaches only what your Clio permissions allow." By that account, your Clio permissions set the boundary, and anything outside them is out of Claude's reach. The listing adds a separate check on changes: Vincent, Clio's legal AI agent, asks before it creates or changes a record, and Claude puts that request to you.